Two eval runs are needed for a fold that produces a skill, namely the new variant plus a check with and without the skill on that domain's tasks, while a merge or an as-tool change needs only the new variant. Claude lists these runs, with estimates, whenever a check-in proposes the next change. The separate stop before an uncovered paid run, which in practice is the baseline, gives the conversation count, a token estimate and the basis for it. These spending rules belong to the single-agent-loop skill in Anthropic's anthropics/single-agent-loop-kit repository.